`X-Api-Key` removal code that existed so a request sent only an authentication token should be deleted when moving the Python, TypeScript, Go, PHP or Ruby SDK to Claude API version `2026-10-21`. Rewriting it to remove `Authorization` would strip the token itself. A client now holds one credential, so confirm that it is the token. When code passes no credential and both `ANTHROPIC_API_KEY` and `ANTHROPIC_AUTH_TOKEN` are set, the key wins.